**Checking my understanding: with the QuickDesign skill, any Seedance R2V prompt that generates audio and has someone's lines in quotes gets the no-music, no-subtitles text by default?**

That's correct. The default applies when two conditions hold together: the reference-to-video (R2V) prompt uses `--generate-audio`, and it contains quoted speech. Every such prompt gets these two short lines:

```
No music score. No subtitles or on-screen text.
```

The QuickDesign skill is specific about the form. It calls for the short version, with no longer rewrite and no enumeration of ambient sounds. The exceptions are cases where the user explicitly asks for music or explicitly asks for burned captions.